**Q: We run Code sessions on several Linux machines over SSH. When Claude Desktop on 3P complains about the launcher's Claude Code version, how do I tell which machine is at fault?**

The card's title tells you. For a Code session over SSH, when the corporate launcher (the program your organization uses to start Claude Code) runs a version that Claude Desktop on 3P doesn't accept, the title of the card also names the host.

Investigate the launcher on that machine. For a macOS or Linux host over SSH, the launcher is named in the host's Claude Code `managed-settings.json` file or `managed-settings.d` folder, not in a configuration profile. This holds from any device, Windows included. Sessions on a Windows host over SSH start without a launcher.